A connector review request, in sign-up from your connector, can be stopped or canceled in two cases. Sign-up from your connector is part of signing in with Claude, a beta service, and shows a Claude dialog box offering **Continue with Claude** to people who add your connector. The first case is a change to your OAuth app that starts a review of the app itself, which cancels an open request. The second is a data setting on your Claude Console organization, such as zero data retention, which blocks submitting connectors in the Console.